Ranking the SDKs by how cleanly the loop can deny a tool call on the Claude API's beta tool runner gives a short list. TypeScript and PHP block the function only if you push a `tool_result` for each call. Ruby blocks it, yet leaves you to count those turns because `max_iterations` does not. One SDK carries no such caveat: Java, whose take-over (supplying the assistant message and tool results yourself) goes through `runner.setNextParams(...)`. Limiting the number of turns is still advised for any take-over.